One feature fails and another goes through when a developer tests a physical-therapy progress app. His organization has HIPAA readiness enabled on the Claude API. The request with code execution returns a `400`:

```json
{
  "type": "error",
  "error": {
    "type": "invalid_request_error",
    "message": "The requested features are not available for HIPAA-configured organizations: code_execution."
  }
}
```

A request with the browser use tool succeeds, so he considers using it with patient notes.

He must not. Protected health information (PHI) stays out of every feature marked "No" for HIPAA in Anthropic's feature eligibility tables, whether or not the API rejects the call. The browser use tool is marked "No", and requests that include it are not blocked. For the `400`, he removes the named features and retries. A workload that doesn't require HIPAA readiness can use those features from a separate organization.